# Exemption and lawfulness: GLBA and the CCPA in privacy triage

An exemption from one privacy law does not settle whether an activity is allowed. The `use-case-triage` skill in the privacy-legal plugin of Anthropic's claude-for-legal repository makes this point with GLBA, a US federal regime, and the CCPA, a state consumer privacy law.

As the skill describes it, GLBA / Reg P governs financial account data and "nonpublic personal information" (NPI) about consumers. It applies to financial institutions and to their non-affiliated third parties. Its restrictions on sharing NPI for marketing are substantive, and they exist separately from, and in addition to, any exemption that state privacy law grants.

An activity may be "exempt" from the CCPA under § 1798.145(e) because GLBA covers it. That activity remains bound by GLBA's restrictions, for example § 6802(a)-(c) on NPI sharing. In the skill's words, "the CCPA exemption does not make the activity lawful; it just moves the governing framework to GLBA."

This explains the order of work in Step 3, the mandatory assessment check. Claude is instructed to ask first whether the processing touches a federally regulated data category, which the skill calls the activity-based federal overlay question. Where it does, the federal overlay is usually the controlling framework rather than state privacy law, and Claude must research and cite the specific provision before moving on.

Regime-by-regime research comes afterward. The practice profile, a CLAUDE.md file, lists the applicable regimes under `## Regulatory footprint`. For each, Claude looks up the mandatory privacy or data-protection assessment triggers that are currently operative, gives pinpoint citations to the controlling statute, regulation or regulator guidance, and records effective dates. Because national and state regulators revise their trigger lists regularly, the skill warns against a static checklist. Where the answer is uncertain, Claude is to flag it for attorney verification and not guess.